# Questions and answers on the enterprise-search plugin's search-strategy skill

The search-strategy skill, found in the enterprise-search plugin of the GitHub repository anthropics/knowledge-work-plugins, instructs Claude on searching several connected tools for one question. Each tool, such as chat, email or a wiki, is called a source.

**Does every unclear query trigger a clarifying question?**
No. The skill tells Claude to hold back in two situations. One is a query that is clear enough to produce useful results. The other is minor ambiguity that can be settled by returning results from multiple interpretations.

**Are sources searched one after another?**
They are not. Claude is instructed to run searches across sources in parallel every time and never in sequence. The skill says the whole search should take about as long as the slowest single source, not the combined time of all of them.

**Which failures does the skill plan for?**
It lists four fallback cases: a source that is unavailable, a source that yields no results, a search in which all sources return nothing, and a source that is rate limited.

**What gets removed first when results are too few?**
Date filters come off first, so the search covers all time. Source or location filters are removed second, and less important keywords third. In the fourth and final step, only the core entity or topic terms are kept.

**Would a keyword be dropped before a date range?**
Not under the skill's order. Both kinds of filter are removed before any of the less important keywords.